**A Claude Desktop session keeps running under an incomplete policy**

Users aren't blocked when Claude Code managed settings on their computer leave out a limit from the organization's Claude Desktop policy. Administrators learn of the gap from reports in up to three places: a message inside Code sessions, a warning stored on the device, and an event on their collector. The collector route depends on configuration, since it needs `otlpEndpoint` and is silenced when `otlpDesktopLogLevel` is `off`. These reports come from the policy status check on the device, which needs Claude Desktop 5.1231.0 or later.